**A conversation between two engineers about a growing message history**

*The setting: an agent loop on Claude Fable 5.1 that repeats a reminder asking the model to batch independent tool calls.*

**Junior:** After twenty rounds of tool results, my `messages` array has twenty copies of the same reminder. Did I wire it up wrong?

**Senior:** Show me one of them.

**Junior:** They all look like `{"role": "system", "content": "...", "clear_at": "next_user_message"}`.

**Senior:** That is a turn-scoped system message, a beta feature of the Claude API that needs the header `mid-conversation-system-clear-at-2026-08-21`. Twenty copies is correct. You add a new one every time you return tool results.

**Junior:** Then the model reads the reminder twenty times?

**Senior:** It reads the newest copy only. As soon as a later user message exists, the API clears the entry, so the first nineteen are already cleared.

**Junior:** I am still sending them in the array, so I assume I pay for them.

**Senior:** You don't. A cleared message stays in the array, but it is invisible to the model and costs no input tokens.

**Junior:** I would still like to tidy up. Can I filter them out before each request?

**Senior:** Leave them alone. Deleting one is an edit to an earlier turn, and so is changing its wording. Either edit invalidates the thinking blocks that came after that message, and in a loop like yours the assistant turns go back with their thinking blocks included.

**Junior:** So my code appends a copy and never touches the old ones.

**Senior:** Yes. The clearing is the API's job.